The network dropdown and the validation of wallets headed into Tres Finance both rely on one list: the valid values of the `ParentPlatform` enum. Claude must obtain it live on the on-chain path by calling `introspect("ParentPlatform")` against the TRES MCP schema, and a hardcoded copy is not allowed as a substitute. That requirement appears in Step OC-3 of tres-wallets-upload, the wallet onboarding skill in the TRES Finance plugin for Claude Code.